An internal service that receives a request from a Claude Code cloud session running in the organization's network can confirm the caller first. It does so by validating the session token and granting access only after that check. In self-hosted environments, where cloud sessions execute on infrastructure the organization operates, this practice is called verifying session identity. The feature it belongs to is a public beta on Team and Enterprise plans and stays off unless enabled.